**Forum thread: "Do I need to count prompt tokens before setting `max_tokens`?"**

**Question.** My Python script sends documents of very different lengths to `claude-opus-5-6` on the Claude Messages API. I want the longest output that fits. Must I work out the input size each time? I may switch to streaming later, too.

**Accepted answer.** You can skip the calculation. Ask for a large amount and check `stop_reason`, the field that says why Claude stopped. A value of `model_context_window_exceeded` tells you that the context window filled up, so you received the most output that your input left room for. Treat that response as truncated. The core of a helper such as `get_max_possible_tokens(client, prompt)` is:

```python
response = client.beta.messages.create(
    model="claude-opus-5-6",
    messages=[{"role": "user", "content": prompt}],
    max_tokens=20000,
)

match response.stop_reason:
    case "model_context_window_exceeded":
        print(f"Generated {response.usage.output_tokens} tokens (context limit reached)")
    case "max_tokens":
        print(f"Generated {response.usage.output_tokens} tokens (max_tokens reached)")
    case _:
        print(f"Generated {response.usage.output_tokens} tokens (natural completion)")
```

The `max_tokens` case means you got exactly the number requested. The limit is 20000 because the Python SDK insists on streaming once `max_tokens` passes about 21k. If your request enables Resumable Messages (beta), follow that feature's steps for these two stop reasons instead.

**Follow-up on streaming.** A stream reports the reason in its `message_delta` event. The opening `message_start` event has the field set to `null`, and the remaining event types omit it.

```python
with client.messages.stream(
    model="claude-opus-5-6",
    max_tokens=1024,
    messages=[{"role": "user", "content": "Hello!"}],
) as stream:
    for event in stream:
        if event.type == "message_delta":
            stop_reason = event.delta.stop_reason
            if stop_reason:
                print(f"Stream ended with: {stop_reason}")
```